**Q: I assumed the approval check was a quirk of the `.mjs` script. If I hand-write the eval runner instead of using the Claude API skill's `runner-scaffold.mjs`, I can drop it, right?**

No, a hand-written replacement needs its own harness-integrity gate. Compute a sha over the runner file plus `_state.json.harness_paths`, and refuse to run on a mismatch until the user re-approves. That approval belongs to the human user and never to the AI agent, exactly as with the scaffold's `--approve-harness` flag.

The replacement also keeps these scaffold properties:

- The `--variant`, `--model` and `--reps` flags.
- Rep-aware filenames, such as `traces/<id>_rep<k>.json`, with resume.
- Backoff.
- A per-case wall-clock ceiling.
- A failure sidecar, a separate file for recording failures.